**A draft ready before the review meeting**

A postmortem draft should already exist by the time anyone books the review meeting. Claude Cowork can arrange that by checking PagerDuty each weekday at 6pm for incidents resolved in the last 24 hours, running the `/incident-response` skill on each, and saving the result to `Incidents/<incident-id>/incident-response-draft.md`. The feature behind this is a scheduled task, started from Scheduled in the sidebar or by a request to Claude.